# Design note: choosing a connector level for a team that schedules tasks and uses Claude Code

**Context.** An engineering group on a Claude Enterprise plan uses a Jira connector in scheduled tasks and in Claude Code sessions in Claude Desktop. Its custom role needs a connector permission level for the Jira tools.

**Option 1, "Always allow."** All tools are available, and each member may set their own approval to "Always allow" and skip per-call confirmation.

**Option 2, "Always ask."** The tools stay available, each call needs the member's confirmation, and "Always allow" disappears from the personal approval menu for them. Two consequences matter here. First, unattended work can be affected: cloud scheduled tasks may pause for approval or complete without those tools, and so may scheduled tasks on a member's computer (Claude Code routines excepted) once Claude Desktop is up to date. Second, the prompt isn't universal. Claude Code sessions in Claude Desktop that run locally or over SSH get no extra confirmation from the role. There, Claude Code's permission mode and saved rules decide, and a tool can run without asking, unless the organization-wide tool policy is "Always ask" too.

**Option 3, "Blocked."** The connector or tool is hidden, and Claude can't see or call it.

**Decision.** Set Jira to Custom, the mode that configures tools individually. Tools that scheduled tasks depend on get "Always allow," and tools the group shouldn't use get "Blocked."

**Limits.** The organization-wide tool policy remains the ceiling on these grants. The settings also skip members whose role is User, Admin, or Owner: they see every enabled connector, subject to that policy, and Owners and Admins always see each one so that they can configure it.